The Claude API currently includes no fine-tuning offering. Fine-tuning means further training a pretrained language model with additional data, and a developer cannot do this to Claude through the API at this time. Anyone interested in exploring the option should ask their Anthropic contact. Claude itself has been through fine-tuning already: it was tuned to be a helpful assistant, so it is not a bare language model.